**Maintainer's checklist: bug, or boundary?**

Before anyone on the team opens a GitHub tab about Claude for Foundation Models (the beta Swift package that makes Claude a server-side model in Apple's Foundation Models framework on the OS 27 betas), place the complaint in one of two groups.

**Group A: boundaries.** These are absences by design. Apple's provider protocol cannot represent the feature, so the package does not offer it.

- "I can't submit many prompts as a batch." Batch processing is unavailable.
- "There is no call to upload a file." The Files API is unavailable.
- "I want a token count before I send." Token counting is unavailable.
- "I need to attach a beta header." The package has no means of sending beta headers.

For group A, change the design. An app that depends on one of these features has to obtain it outside this package.

**Group B: bugs.** A supported capability, such as streaming, guided generation or tool calling, misbehaves.

- [ ] Visit https://github.com/anthropics/ClaudeForFoundationModels, where the source, the issue tracker and a runnable example live together.
- [ ] Try the runnable example, to see whether the fault appears without our app code.
- [ ] Read the relevant part of the source and search the tracker for an existing report.
- [ ] File an issue on `anthropics/ClaudeForFoundationModels`. Bug reports are welcome there.
- [ ] Do not prepare a pull request. Contributions of that kind from outside are not being accepted during the beta period, so put the diagnosis into the issue text.